**Q: My friends and I study together. Does the Kuliko AI plugin have anything for sharing?**

It does. The Kuliko AI plugin for Claude, which connects your Kuliko study library to Claude, lists seven sharing tools, and five of them involve what Kuliko calls a share group. `create_share_group`, `get_share_group` and `list_share_groups` concern the groups themselves, while `add_share_group_member` and `remove_share_group_member` concern their membership. The remaining two deal with shares: `list_outgoing_shares` and `revoke_share`. Going by the names, the set covers adding people and removing them, as well as listing outgoing shares and revoking one.